**Q: I've read too many security reports that just say "coverage was thorough." What does Claude Security's configuration audit actually quantify?**

The Configuration Interaction Audit in the Claude Security plugin follows the rule "Report numbers, not adjectives." Claude is told to count:

- options inventoried, and the security-relevant subset of them;
- enforcement points (code locations where a security check actually executes) analyzed, out of the total found;
- connections in the interaction map (the record of where code links options), plus the pairs and triples analyzed;
- known combinations, meaning those rejected, warned about or documented, recorded as covered;
- findings per class and consequence, each with its minimal-set size, the number of options in the smallest set that produces the effect.